**Q: The IAM permission is definitely there; I've checked twice. Claude Tag still gets 403 from the cloud API on a federated connection. What else?**

When the AWS role or Google identity behind a federated agent access connection already has the permission, check three things:

* **Revoked AWS sessions.** After a role's sessions are revoked, AWS denies requests until Claude signs in again, which happens within about five minutes if AWS keeps answering 403.
* **Another AWS policy.** A bucket policy, permissions boundary, or service control policy can deny the action.
* **No token.** Claude's requests may be arriving without credentials, for example when an allowed domain entry covers the same host and is used instead of the connection.